**What kind of organization is Addgene?**

A university purchasing officer receives a request from a neuroscience lab to add a plugin to Claude. The plugin carries the name of an organization he has never dealt with, and before answering he wants to know whether it is a commercial vendor, what it holds, and who makes those materials.

The Claude marketplace listing for the Addgene plugin answers all three points in one sentence: "Addgene is a nonprofit repository for plasmids, viral vectors, and other materials developed by the global research community."

According to that listing, Addgene is a nonprofit, and its role is that of a repository. Its holdings include plasmids and viral vectors along with other materials, and the research community around the world developed them. The plugin that the lab asked for connects an Addgene account to Claude so that the user can search Addgene's catalog for plasmids and viral preps.